Every morning an office manager named Tom opens the same applications, arranges their windows, clicks through a few web pages and runs a command in the terminal. He wonders which parts of this routine a language model agent could carry out on his Mac.

MacOS-MCP, an open-source MCP server in the Claude marketplace, lists task types that match his routine. It enables LLM agents, that is, agents driven by a large language model, to perform real-world tasks such as app launching, window management, UI interaction, browser automation, desktop state capture and shell execution. Opening applications falls under app launching, arranging windows under window management, the web pages under browser automation, and the terminal command under shell execution. MacOS-MCP carries out these tasks using native macOS accessibility and automation APIs.